**Offboarding someone who created Admin API keys: what do I do about the keys?**

*Claude Enterprise org. User is already removed.*

Rotate them. Removing the person left their keys active, since Admin API keys belong to the organization, and a key's secret works for anybody who has a copy of it. That could include the departing employee.

Follow this sequence:

1. Create replacement Admin API keys.
2. Move your integrations over to the replacements.
3. Delete the old keys.

Deletion comes last, after the integrations have switched. You can delete in the **Keys** section at https://claude.ai/admin-settings/api-access or at https://admin.claude.com/api-keys. Waiting is no substitute, because keys created in claude.ai do not expire.